**Anthropic Economic Index plugin**

The Anthropic Economic Index plugin is listed in the Claude marketplace on claude.com, where it can be added to Claude. It queries the Anthropic Economic Index, a public dataset on Claude usage measured from Claude conversations. The listing sums up its purpose as "Explore public data on how the world uses Claude". The plugin is read-only.